The breadth pass is a deliberate exception to the one-change-per-round rule of eval hill-climbing on a Claude-powered app. It applies minimal coverage for many uncovered dimensions at once, and three reasons justify that. The dimensions are independent of one another. The question being asked is coverage, not attribution of a score change to a particular edit. And no single dimension would move the score enough to be measured on its own.